**Q: I'm curious what goes on after I type a question into Anthropic's Enterprise Search plugin. Does Claude go through my tools one by one and hand me a separate pile of hits from each?**

No. In Enterprise Search, a plugin from Anthropic's knowledge-work-plugins repository, one query searches all your connected tools simultaneously, and you get one answer back. Claude decomposes your question, runs targeted searches across every connected source, and synthesizes the results into a single coherent answer with source attribution.

The plugin's README gives a made-up example. Asked "What did we decide about the API redesign?", Claude finds a chat thread, a follow-up email and an updated design doc. It then replies with one short summary covering the decision, the spec and the doc.